One browser driver instance can serve several runs of the Anthropic TypeScript SDK's beta tool runner, because the runner leaves the browser open when a run ends. The consequence is that nothing in the runner will ever close it. Once the last run with the `browser_toolset_20260801` driver has finished, the developer's own code must release it by calling the instance's `close()` method.

```ts
await browser.close();
```